**We're a consulting firm preparing a financial report and a client deck. I assumed Ocean Depths from the theme-factory skill was meant for this kind of work. Is it?**

Both documents match what the theme recommends. The Ocean Depths file in the theme-factory skill of Anthropic's `anthropics/skills` repository has a "Best Used For" heading that names four uses: "Corporate presentations, financial reports, professional consulting decks, trust-building content." Your financial report appears on that list directly, and your client deck fits under professional consulting decks. The same file, `skills/theme-factory/themes/ocean-depths.md`, characterizes Ocean Depths as a professional and calming maritime theme.